**How to set up Personal Finance in Claude and link a first bank**

Before you begin, check that you are eligible. Personal Finance, which lets Claude read your financial accounts, is a US-only beta for Pro, Max, and Ultra subscribers. Free, Team, and Enterprise plans don't include it. It works on the web, Claude Desktop, Claude for iOS, and Claude for Android, but it is being released gradually, so it may not have reached your account yet.

1. Open Claude and find "Personal Finance" in the side menu. If it isn't visible, hover over More.
2. Select "Get started."
3. Choose your goals or skip them, then select "Continue."
4. Select "Link accounts with Plaid." Plaid is a network that connects apps to banks.
5. On the "Connect Plaid to Claude" screen, review what Claude will be able to access and select "Continue."
6. In Plaid, choose your bank, sign in, and pick the accounts to share. This sign-in happens through Plaid, so Claude doesn't ask for or see your bank password.
7. Back in Claude, wait until your accounts show, then select "Link another account" or "Done."

Where Plaid appears depends on the platform. The web version opens it in a new window, Claude Desktop opens it in your default browser, iOS shows it inside the app, and Android opens a browser tab. Finish within 10 minutes, then return to Claude right away. Transactions can take a few minutes to sync, so they may not all be there the moment linking ends.